The Claude changelog entry titled "Set up Claude for a public Slack channel before it joins" is dated Oct 20, 2026 and carries the Beta label. It announces that Claude can now be configured for a public Slack channel ahead of time, while Claude is still not a member of that channel. The configuration happens in the admin settings of Claude Tag, and the entry lists Slack as its surface.